A beta Managed Agents vault can be both archived and deleted from the Anthropic TypeScript SDK, and the two calls return different types. Deleting gives `BetaManagedAgentsDeletedVault`, while archiving gives `BetaManagedAgentsVault`, the same type that creating, fetching and updating a vault give. Listing vaults gives `BetaManagedAgentsVaultsPageCursor`. Every one of these operations is a method of `client.beta.vaults`.

```
client.beta.vaults.create({ ...params })             // POST /v1/vaults
client.beta.vaults.list({ ...params })               // GET /v1/vaults
client.beta.vaults.retrieve(vaultID, { ...params })  // GET /v1/vaults/{vault_id}
client.beta.vaults.update(vaultID, { ...params })    // POST /v1/vaults/{vault_id}
client.beta.vaults.delete(vaultID, { ...params })    // DELETE /v1/vaults/{vault_id}
client.beta.vaults.archive(vaultID, { ...params })   // POST /v1/vaults/{vault_id}/archive
```